An HR generalist supports staff in both the UK and California, and she worries that an answer about leave could apply the wrong region's rule or turn "up to" into a promise.

The instructions of a Claude project, which apply to each chat started in that project, can set rules for this. For a project holding the handbook and leave addenda, she can use this text and adjust the details for her team:

```text
Answer only from the documents in this project. Quote the section you used, with its heading. Say which employee group and location each answer applies to, and say plainly when the documents don't cover something.

Keep the policy's own wording on entitlements ("may," "up to"). Do not recommend a decision about a person.
```

The quoted heading lets her trace each answer, and the last line leaves decisions about people with her team.